# Cloud Recording Events over Zoom WebSockets

The Zoom plugin is a partner-built Claude plugin kept in Anthropic's knowledge-work-plugins GitHub repository, and it includes a reference for the events Zoom delivers over WebSockets. Several of those events follow a cloud recording after capture has finished.

The event `recording.completed` is triggered once a cloud recording has been processed and is ready for download. Its `payload.object` identifies the meeting through `id`, `uuid`, `host_id`, `topic`, `start_time` and `duration`. Two summary fields, `total_size` and `recording_count`, describe the recording as a whole, and the `recording_files` array lists the individual files. In the reference's example, `recording_count` is 2 and `total_size` is 157286400, made up of an `MP4` file of size 104857600 and a `TRANSCRIPT` file of size 52428800.

Entries in `recording_files` can include `id`, `meeting_id`, `recording_start`, `recording_end`, `file_type`, `file_size`, `download_url` and `status`. The two example entries differ in how many of these fields they carry. The `MP4` entry shows all eight, while the transcript entry shows four:

```json
{
  "id": "file124",
  "file_type": "TRANSCRIPT",
  "file_size": 52428800,
  "download_url": "https://zoom.us/rec/download/..."
}
```

Three further events cover removal and restoration. Moving a recording to trash triggers `recording.trashed`. Restoring it from trash triggers `recording.recovered`. Permanent deletion triggers `recording.deleted`. The Zoom plugin's reference describes these three by their trigger alone and shows no example payload for them.